Improving overall performance for applications that give Claude tools to call was the purpose of one Claude Platform release on February 24, 2025. Anthropic delivered the improvement as a new implementation of tool use and named it for how economically it handled tokens: the token-efficient tool use implementation.